"Start simple," "Use examples" and "Test incrementally" are three of Anthropic's best practices for building a custom Claude skill. Starting simple means writing basic Markdown instructions before adding complex scripts, since the skill can be expanded later. Using examples means putting example inputs and outputs in skill.md, the skill's core file, so Claude understands what success looks like. Testing incrementally means testing after each significant change instead of building a complex skill all at once.